An esports tournament organizer has an agent that updates brackets in a desktop client and posts results on league websites. The prototype calls the Claude API with Claude Opus 5, but the rest of the company's stack is billed through Google Cloud, and the developer expects to rewrite the tool definitions.

The tool definitions carry over. The computer use toolset (`computer_toolset_20260801`) and the browser use toolset (`browser_toolset_20260801`) became available on Google Cloud on August 20, 2026, and requests there used the same `tools` entries as on the Claude API. The first toolset covers the desktop client, and the second drives a browser that the organizer's application hosts.

The model list matched as well. Both toolsets had been released on the Claude API a day earlier, August 19, for Claude Fable 5, Claude Mythos 5, Claude Opus 5, Claude Sonnet 5, and Claude Opus 4.8. Google Cloud received them for those same five models.